**Q: Is Claude Opus 4.1 still around anywhere, and what is it listed at compared with Opus 4?**

Claude Opus 4.1 is retired, except on Claude Models on Google Cloud (Google managed) and Bedrock. Claude Opus 4 is retired too, with a single exception: Claude Models on Google Cloud (Google managed).

Anthropic lists both at the same prices, in USD per MTok (million tokens). Base input is $15 / MTok and output is $75 / MTok. For prompt caching, writing a prefix to the 5-minute cache is $18.75 / MTok, writing to the 1-hour cache is $30 / MTok, and cache hits and refreshes are $1.50 / MTok. On these partner-operated platforms the cloud provider invoices you, so check the Google Cloud or Amazon Bedrock pricing page for official prices.